**Q: My Zoom webhook endpoint accepts requests fine. I assume the signature check is something I can try out after launch?**

The Zoom plugin advises the opposite order. Its webhooks subscriptions reference (`partner-built/zoom-plugin` in Anthropic's knowledge-work-plugins repository) says to test the endpoint and validate its signature handling before going live. Signature handling means confirming that an incoming request carries a valid signature. In the reference's Express example, the handler computes an HMAC-SHA256 hash using the webhook secret, compares the result with the `x-zm-signature` header, and rejects a mismatch:

```javascript
if (!verifyWebhookSignature(req, WEBHOOK_SECRET)) {
  return res.status(401).send('Unauthorized');
}
```

`verifyWebhookSignature` is the example's function that performs that comparison.